Picture a workflow run that pauses when its session reaches the budget and is then left alone for more than a day. It may have ended by the time the budget is raised, because time spent paused might still count against how long the run is allowed to live. Claude Managed Agents (beta) gives each dynamic workflow run 24 hours by default, or less if the agent chose a shorter lifetime; your application can't choose the value. A run that exceeds its lifetime reports `"timeout_error"` in `result.error.type`.